Incognito chats have a capability limit for users who have the new Claude experience: Claude can't create files or run code in them. An incognito chat is a temporary conversation that isn't saved to chat history or to Claude's memory. A user with the new Claude experience who needs Claude to produce a file or execute code won't be able to get that done in incognito mode.